A server that already receives live data from Zoom meetings does not need a different connection protocol for webinars or Video SDK sessions. What changes between these products sits at the start: the name of the first webhook event and the payload field that holds the ID. After connection, signaling (control) and media (data) messages work the same way. The partner-built Zoom plugin for Claude, in anthropics/knowledge-work-plugins, states this about the Zoom RTMS two-phase WebSocket design.